Session configuration forms one half of what you pass when creating a scheduled deployment in Claude Managed Agents (beta); the other half is a `schedule`, written `Schedule` in the C# and Go SDKs. Within the session configuration, agent configuration and environment configuration are mandatory. Files, GitHub, memory stores and vaults are accepted but optional. Note one condition on the optional items: `file` and `github_repository` resources work only with a cloud environment.